Two web addresses that look almost alike have turned up in the handover notes given to a new systems administrator, and she suspects that one is a typo. Both relate to Stack Internal, the Claude marketplace plugin from Stack Exchange, Inc.

Neither address is a mistake. Under "What's included", the plugin's listing shows two separate MCP connections, each a named entry that connects to its own host. Stack Internal MCP EU connects to mcp.eu.stackinternal.com, and Stack Internal MCP US connects to mcp.stackinternal.com. The only difference in the host names is the "eu" segment, which the EU connection has and the US connection lacks; there is no "us" segment in the US host. She can correct the notes by pairing each host with its connection name, so the next reader sees that the Stack Internal plugin includes both.